**Q: I assumed Windsor.ai for Search Ads was read-only, just reports in Claude. Can it really not touch my campaigns?**

It is not read-only. The plugin includes a skill named `search-ads-manage`, which makes confirmed changes on Google Ads and Microsoft Ads (Bing Ads) through Windsor.ai. It can pause or enable campaigns, ad groups, ads and assets. It can also set budgets, bids, max CPC, target CPA and ROAS. Two conditions in the skill's description matter: the changes are described as confirmed changes, and the platforms named for them are Google Ads and Microsoft Ads, while Yahoo! JAPAN Ads is not named for this skill.